Without routings or actuals from closed jobs, machine hours for a quote have to come from lower on a four-step ladder. The starting point becomes rung 3, the confirmed design, or rung 4, first principles, where no confirmed geometry estimate exists, and the two missing tabs are named. The full order is current routing, closed-job actuals, confirmed design, first principles, as laid out by the quote-build skill in Anthropic's Claude for Manufacturing plugin.